`tinyphone-lost-phone` is a skill in the Tinyphone plugin for Claude. It applies to a lost or stolen iPhone that Tinyphone manages. The marketplace listing names five things the skill covers: locking the phone with a message, making it ring, seeing where it is, unlocking it when found, and erasing it. The listing adds that Claude asks the user before erasing a phone or turning on Lost Mode.